A startup's bug-triage tool for game studios runs on AWS, and its Java developer has been asked to connect it to Claude Platform on AWS. He reached for the Bedrock artifact first, but the Anthropic Java SDK serves Claude Platform on AWS through a separate dependency, `com.anthropic:anthropic-java-aws`. Its `AwsBackend` class, the platform-specific backend that the client accepts, is available in beta.

The artifact goes in the build alongside `anthropic-java`, with matching versions. `AwsBackend.builder()` creates the backend through a builder. `AwsBackend.fromEnv()` instead reads the `ANTHROPIC_AWS_WORKSPACE_ID` environment variable and the AWS default region/credential chain. Since the triage tool already gets its region and credentials from that default chain, he sets the workspace variable and writes:

```java
AnthropicClient client = AnthropicOkHttpClient.builder()
    .backend(AwsBackend.fromEnv())
    .build();
```